**How do I measure time to first token for streamed Claude responses? I assumed I'd need my own timer, or that streams have a different span name in the Anthropic SDK's OpenTelemetry traces.**

You need neither. A streamed Messages API request uses the same span name as a non-streamed one, `anthropic.messages.create`, with two extra attributes. `gen_ai.request.stream=true` marks it as a stream. `gen_ai.response.time_to_first_chunk` gives the seconds from sending the request to the first `content_block_delta` event, and that is your time-to-first-token metric.

When extended thinking streams, the first delta is a thinking delta, so the number doesn't measure the wait for visible text. Span duration is a different measure, since the span covers the whole response and ends when the stream is fully read or closed. These spans are in beta, and names can change between versions.